**`(pilot wall-clock) × (N cases / M pilot cases)`**

This expression gives the expected duration of a full eval run for a Claude-powered app. M is the number of cases in the pilot, a small trial run timed end-to-end, and N is the number of cases in the full set.

```
full-run wall-clock = (pilot wall-clock) × (N cases / M pilot cases)
```

As an illustration, a pilot of 8 cases that takes 6 minutes projects to 60 minutes for 80 cases. The pilot time is always a measured value, and intuition is never a substitute.